One helper function at an online print shop bundles a customer's artwork, their brief and the shop's bleed guidelines into a list. Sent as the customer's message to Claude, the list works. Returned from the shop's lookup tool, the same list triggers a validation error.

The guidelines are `search_result` blocks, which carry citable content with a source and title, and the Messages API has different mixing rules for each placement. A user message may combine them with text, image, document or any other content block. A `tool_result` is stricter: once its `content` array holds one `search_result`, every block in that array must be a `search_result`.

Keep the artwork and brief in the user message, and have the tool return only search results:

```json
{
  "type": "tool_result",
  "tool_use_id": "toolu_01A09q90qw90lq917835lq9",
  "content": [
    {
      "type": "search_result",
      "source": "https://example.com/guides/bleed",
      "title": "Bleed Guidelines",
      "content": [{ "type": "text", "text": "Extend backgrounds past the trim line." }],
      "citations": { "enabled": true }
    }
  ]
}
```